A team running Claude Code on Google Cloud's Agent Platform may want its traffic to pass through an LLM gateway, or to reach a custom endpoint. Either case calls for overriding the endpoint URL, which is the job of the environment variable `ANTHROPIC_VERTEX_BASE_URL`. Choosing which GCP project the requests are addressed to is a separate matter: put that project's ID in `ANTHROPIC_VERTEX_PROJECT_ID`.